**`onFailure: "block"` on Claude Code hooks**

`"onFailure": "block"` is a setting for Claude Code hooks, the user-defined handlers that run automatically at points in a session. It makes Claude Code stop the action when the hook itself fails or times out. The default on most events is the opposite: the action is still carried out, so a policy hook with a mistyped path or a crashing script lets everything through. The setting works on `command`, `http`, and `mcp_tool` hooks. It requires Claude Code v2.1.295 or later, and on `mcp_tool` hooks it requires v2.1.328 or later.